Omar builds mobile apps in VS Code with Claude Code. Over a few months he has accumulated rules about what Claude is allowed to do, and he has lost track of them. He wants to review the list, delete an outdated rule from his local settings, and add a new one for the project.

In Claude Code 2.1.269 the VS Code extension gained a Permission rules dialog. It lists permission rules, and it adds or removes them in user, project, and local settings. That covers both of Omar's changes: he removes the local rule and adds the project rule from the same dialog.

Some rules cannot be changed there. Startup-option rules, session-only rules, and managed rules stay read-only in the Permission rules dialog.